**Q: I'm revising an Agent Skill that's already in use. I thought the eval baseline always had to be a run with no skill. Is that still right here?**

When you are improving an existing skill, use its previous version as the baseline, the run you compare your results against. There are three steps.

First, snapshot the skill before you edit it:

```
cp -r <skill-path> <workspace>/skill-snapshot/
```

Here `<workspace>` is the directory alongside the skill where eval results are kept. Second, point the baseline run at that snapshot. Third, save the baseline's results to `old_skill/outputs/` instead of `without_skill/`, which is the directory used when the baseline has no skill at all.